# Questions about optional flags on the Claude Code self-hosted runner

The runner executes Claude Code cloud sessions on your own hosts as part of a self-hosted environment, which is in public beta on Team and Enterprise plans.

**How does a runner find my self-hosted Agent Proxy?**
Pass `--agent-proxy-url <url>` or set `SELF_HOSTED_RUNNER_AGENT_PROXY_URL`, which is unset by default. The value is an `https://` URL that contains no user name or password.

**Can I add proxy authorization flags alongside it?**
No. `--agent-proxy-url` can't be combined with either `--proxy-authorization-command` or `--proxy-authorization-file`.

**Will the runner set up git for me?**
Only when asked, because `--configure-git` (`SELF_HOSTED_RUNNER_CONFIGURE_GIT=1`) is off by default. When on, it does four things at startup:

- writes a global git identity
- enables Anthropic commit signing
- turns on git push negotiation, on Claude Code v2.1.257 or later
- installs commit hooks that append a `Co-authored-by:` trailer

**What name does a runner register under?**
It sends the host's hostname unless you supply `--client-label <label>` or `SELF_HOSTED_RUNNER_CLIENT_LABEL`, which require v2.1.248 or later. The metric `claude_code_self_hosted_runner_info` exposes the value in its `client_label` label.

**Is there a way to inspect tokens?**
`--debug-token-dir <path>` (`SELF_HOSTED_RUNNER_DEBUG_TOKEN_DIR`, unset by default) writes live tokens to disk so that you can examine them. It is a debugging aid and shouldn't be used in production.

**Should I change the API base URL?**
Leave `--api-url` at `https://api.anthropic.com` unless you are testing. It has no matching environment variable.

A production command that uses the first three options looks like this:

```bash
claude self-hosted-runner \
  --environment-secret-file /etc/runner/secret \
  --agent-proxy-url https://proxy.example.com \
  --configure-git \
  --client-label build-host-7
```